**Q: A teammate asked me two things about Enterprise Frontier Safeguards that I couldn't answer: does anyone at Anthropic read our traffic, and would we have any record of it? What should I look up?**

Look up Human Review and Access Transparency. That Enterprise Frontier Safeguards topic covers who at Anthropic reviews your organization's data and what record you get. The feature is in beta.

The reviewer depends on the Anthropic Human Review setting. When it's on, a small, specialized Anthropic team can review what automated safety monitoring finds, and it can stay on only for a workspace on Anthropic-managed storage. Enterprise Frontier Safeguards requires it off. A potential violation can then become a Safety Case for your own team, and the Anthropic staff handling it see limited details and can't read your Transcripts.